Fully automating insurance and removing human brokers is how many insurance-tech companies try to cut costs and speed up processes, according to an Anthropic customer case study. One company takes another path: AI handles the routine work, and brokers stay on to give strategic guidance and solve clients' complex problems. That company is Newfront. Its co-founder and CTO, Gordon Wintrob, put it this way: "Our platform uses AI to handle routine tasks so our brokers can focus on what matters: providing strategic guidance and solving complex problems for clients."